**An allowed site that never appears in search results**

Suppose an agent in Claude Managed Agents (beta header `managed-agents-2026-04-01`) lists `arxiv.org` in the `allowed_domains` of `web_search`, yet receives nothing from that site. One possible cause is an organization-wide domain restriction: the agent gets only the results that pass both the organization's rules and its per-tool lists. If the calls return error results while the session stays alive, an administrator may have disabled web search altogether. Both controls are among the web search settings on the Claude Console's Capabilities page.